Reconnecting or resuming a Zoom WebSocket subscription relies on an identifier that the app has saved. Searching the Zoom Marketplace UI will not turn it up: per the websockets skill of the Zoom plugin for Claude, a partner-built plugin in anthropics/knowledge-work-plugins, the value arrives in the response to the subscription create API call, and the app then stores it. This persisted identifier, required once setup is done, lives in the `.env` key `ZOOM_SUBSCRIPTION_ID`.

```
ZOOM_SUBSCRIPTION_ID
```